**How do ZDR and HIPAA figure into OpenTelemetry export from the Claude API? Just want the rules stated plainly.**

- The export feature is eligible for zero data retention (ZDR), with restrictions that apply to Covered Models.
- A span inherits its status from its origin: it has the same ZDR eligibility as the feature that produces it.
- HIPAA organizations can export metadata.

One boundary matters alongside these rules. When the Claude API has delivered spans to the observability service that you chose, the data is held by that service, outside Anthropic. From that point, the service's retention and access controls are the ones that apply to it.